**800+ custom MCP servers in 8 months**

More than 150 MCP servers in a single month capped an eight-month stretch in which the total passed 800. The servers were custom ones, built to connect AI with business systems, and the people who created them were customers of Workato. Anthropic reports both numbers in its Workato case study and reads them as a sign of surging enterprise demand for AI-to-business connectivity.